**Working with managed rooms by device ID**

A single managed room in the Zoom Conference Room Connector API is identified by device ID, in the path `/crc/managed_rooms/{deviceId}`. There, GET fetches the room (`GetaManagedRoom`), PATCH changes it (`UpdateaManagedRoom`) and DELETE removes it (`Deleteamanagedroom`). Listing rooms uses `GET /crc/managed_rooms` (`ListManagedRooms`), while adding a room uses `POST /crc/managed_rooms` (`CreateaManagedRoom`). The `crc.md` reference in the Zoom plugin for Claude groups these operations under the tag Cisco/Polycom Rooms.